**Where does the Claude Code VS Code extension keep my bookmarks? I've uninstalled it and want them gone too.**

They're in the extension's storage directory, together with each session's saved permission mode. Deleting that directory removes both. These commands apply to a local VS Code window.

macOS:

```bash
rm -rf ~/Library/"Application Support"/Code/User/globalStorage/anthropic.claude-code
```

Linux:

```bash
rm -rf ~/.config/Code/User/globalStorage/anthropic.claude-code
```

Windows PowerShell:

```powershell
Remove-Item -Recurse -Force "$env:APPDATA\Code\User\globalStorage\anthropic.claude-code"
```

Other Claude Code data is stored elsewhere and needs its own cleanup, such as sessions in `~/.claude/projects`, settings in `~/.claude/settings.json` and your saved login, all of which the CLI shares.